A cloud account sometimes knows a Claude model by an ID that doesn't match what a self-hosted Claude Managed Agents server sends. A Microsoft Foundry deployment called `team-a-opus` is one case. The fix is an entry in `inference.model_id_overrides`, with the Claude API ID as the key and the account's ID as the value:

```yaml
inference:
  provider: foundry
  foundry:
    resource: my-resource
  model_id_overrides:
    claude-opus-5-6: team-a-opus
```

Don't point an entry at a different model. Every request is shaped for whichever model the agent names, so key and value have to refer to one and the same model.